Even a Claude Managed Agents (beta) session that is not multiagent announces when its primary thread begins executing, through `session.thread_status_running`. With multiple agents, the primary stream also receives cross-posted transitions from child threads. A thread that is automatically retrying after a transient error produces `session.thread_status_rescheduled`. One that has completed its turn and waits for input reports a `stop_reason` in `session.thread_status_idle`.